Anthropic Sandbox Runtime (`srt`) relies on OS-level primitives, and the restrictions they enforce apply to the entire process tree. The primitive differs by platform. On macOS the tool uses `sandbox-exec` together with Seatbelt profiles that it generates dynamically. On Linux it uses bubblewrap for containerization, with network namespace isolation.